**Q: How do I see which of our Slack workspaces are set up for Claude Tag, or check just one of them?**

Use List Slack Workspaces in Anthropic's beta API.

```
GET /v1/organizations/claude_tag/slack_workspaces
```

It lists the set-up Slack workspaces that the organization owns, newest first by `created_at`. For a single workspace, pass `slack_workspace_id` to look it up by its Slack identifier: `data` then holds that workspace, or is empty when it is not set up. Slack Enterprise Grid is handled differently. A workspace of a Grid that the organization has connected returns 404 until it is set up.